Before moving forward again from a rolled-back release of self-hosted Claude Managed Agents on Docker Compose, think about sessions that vanished when you restored a backup, plus any that someone archived or deleted. Their files may still be on disk, but only until you upgrade. Disabling idle cleanup, which normally spares idle sessions' `/workspace` files, gives them no protection here. The upgrade itself deletes those session volumes, so make your copies ahead of it.